**How to Build the Prior-Year Tax Look-Back in an Estate & Tax Brief**

These are the instructions that Step 3 of the `estate-and-tax-brief` skill, in Anthropic's Claude for Financial Advisors plugin, gives Claude for the tax portion of a household's brief.

1. **Set the window.** The read is time-bounded, so the dispatch to the extractor (the subagent that reads the system) states the window as well as the schema. The window is the household's most recent filed tax year, with the same year for the constants. If the advisor named a year, hand over that year instead.

2. **Request the report against a filed return.** The look-back report covers filed tax returns only. It does not exist for a trust, a will or any other estate document, so don't ask for one against those.

3. **Pull the actuals from the estate platform,** for example Wealth.com. These are filing status, AGI (adjusted gross income), taxable income, federal and state income tax, capital gains, dividends and deductions.

4. **Pull the year's tax constants.** These are the federal and state bracket tables, plus any other constant the report carries for that year, such as a standard deduction or capital-gains breakpoints.

5. **Show what lies behind each rate.** Report every effective rate with the tax dollars and the income amount behind it, never as a bare percentage, so the advisor can reproduce the arithmetic.

6. **Follow "Cite, never compute."** Attribute each figure to the return or report part an advisor would recognize, as in "the 2024 federal return shows." Never recompute, estimate or fill in a constant that wasn't given. A future-year constant that comes back projected rather than published is labeled as projected wherever it appears.

7. **Keep the job narrow.** The look-back is context for the estate conversation, not a tax plan or a recommendation. Tax strategy is out of scope for the skill.